After submission, C# code has to tell the Claude Message Batches API which batch it is asking about. The answer is already in hand, because the Anthropic C# SDK's `Create` method returns a batch object that includes an identifier. A status check with `Retrieve` and a read of the output with `ResultsStreaming` are both given that same value, the batch's `ID` property:

```csharp
var batch = await client.Messages.Batches.Create(batchParams); // a BatchCreateParams
batch = await client.Messages.Batches.Retrieve(batch.ID);
// once ended: client.Messages.Batches.ResultsStreaming(batch.ID)
```